The cost estimate for improving a Claude-powered translation tool against its eval came in above what the team lead wants to spend. The developer's first idea is to delete test cases at random until the number fits.

An eval hill-climb has four levers for lowering its spend: fewer rounds, fewer reps (repeat runs of each case), a cheaper judge model for grading, or trimming to the discriminating cases. Trimming follows a set procedure:

1. Rank the cases by cross-rep variance from the baseline run, meaning how much a case's result varies between reps.
2. Keep the top K cases for the rounds.
3. At the end, run the full set on both the baseline and the winning version to confirm the result.

The developer offers the lead all four options and lets her pick.